To get Anthropic's slash commands for standups, code review, debugging and incident response, a user first registers the marketplace that holds them by running `claude plugin marketplace add anthropics/knowledge-work-plugins`. After that step, `claude plugin install engineering@knowledge-work-plugins` performs the installation itself. What this two-step sequence installs is the engineering plugin, which Anthropic publishes in its knowledge-work-plugins repository on GitHub.